**Thinking between tool calls after moving to adaptive thinking**

An application built on the Claude API may want the model to think again between one tool call and the next. With adaptive thinking (`thinking.type` set to `"adaptive"`), that is always possible and takes no beta. Budget-based extended thinking is more limited: the capability requires a beta and is restricted to certain models. The behavior is called interleaved thinking, and its beta, `interleaved-thinking-2025-05-14`, should be removed from requests as part of the migration.